"One request, one price" is how a translation service's spreadsheet estimates the cost of each job on Claude Opus 5. Then the service begins having refused jobs retried automatically on other models, and the founder asks whether the formula holds.

That retry feature, server-side fallback (beta, header `server-side-fallback-2026-07-01`), has its billing described per attempt. An attempt is one model's run at the request, and the response reports the billing, so costs should be read from the response. The "Server-side fallback pricing" guide explains how each attempt is billed and where it's reported.

Several rules affect estimates. Prompt caches belong to one model, so the fallback model doesn't read the first model's cache. Each attempt uses the request's `service_tier`. Token counting doesn't accept `fallbacks`, so count with each model's ID. The beta runs on the Claude API and Claude Models on Google Cloud (Anthropic managed).